**The agent I launch has no MCP servers at all, yet `sessions.create` gives me a 400. It does delegate to a helper agent that has one. Related?**

Very likely. In Claude Managed Agents (beta), a cloud environment with `limited` networking keeps `allow_mcp_servers` at `false` unless you change it. While it's `false`, session creation fails with a 400 error when an MCP server's host is missing from `allowed_hosts`, and the check covers agents your agent can delegate to as well as the agent itself. You have two fixes: set `allow_mcp_servers` to `true`, or add the helper's MCP host to `allowed_hosts`. The second, in Python:

```python
environment = client.beta.environments.create(
    name="delegating-agent",
    config={
        "type": "cloud",
        "networking": {
            "type": "limited",
            "allowed_hosts": ["mcp.example.com"],
        },
    },
)
```